**Building a two-sided transcript from the stream alone**

A transcript of a Claude Managed Agents session can draw the client's side from the same stream as the agent's side, since sent events are echoed back. Two things the client sent may be absent: an approval or denial that arrived after its tool call had already closed, and an interrupt issued during a budget pause. Apart from those cases, the echoed types are `user.define_outcome`, `user.custom_tool_result`, `user.tool_result`, `user.tool_confirmation`, `user.interrupt` and `user.message`.